**Q: Different teams here run Claude on four different cloud platforms. Does a model get retired everywhere on the same day?**

Not necessarily, because lifecycle dates are tied to the platform. Microsoft Foundry follows the Claude API lifecycle schedule, and Claude Platform on AWS follows Anthropic's first-party model lifecycle. Amazon Bedrock sets its own lifecycle dates, and so does Claude Models on Google Cloud (Google managed). Watch the two AWS options in particular: Claude Platform on AWS tracks Anthropic's dates, whereas Bedrock has a schedule of its own.